**Does the worker-classification skill in claude-for-legal check who I am before it gives a final answer?**

Yes. The `worker-classification` skill, part of the employment-legal plugin in Anthropic's claude-for-legal GitHub repository, has a consequential-action gate, meaning a check that runs before a step with legal consequences. Ahead of any final "Proceed as IC / employee / agency / vendor" recommendation (IC stands for independent contractor), the skill tells Claude to read the `## Who's using this` section of this file:

```
~/.claude/plugins/config/claude-for-legal/employment-legal/CLAUDE.md
```

Claude looks at the Role recorded there. If the Role is Non-lawyer, the gate applies and Claude asks about attorney review before giving the final recommendation.